**Q: Surely the Log out of all devices button on claude.ai only touches Claude's own sessions? Our app holds its own Sign in with Claude refresh token, so I figured we're unaffected.**

Your app can be affected. When a user clicks **Log out of all devices** on claude.ai, your next token refresh for that user can fail with `invalid_grant`. It is one of several causes of that error, along with the user unlinking your app and an expired or replaced refresh token. Anthropic sends your app no notice when a connection ends.

Respond the same way for each cause: consider the user signed out and send them through sign-in again with offline access. Apps that keep tokens on each device should let the user start it, because it ends their other devices' tokens. Sign in with Claude is in beta.